**Four kinds of ARN in `anthropic_beta_bedrock_agent`, compared**

The `anthropic_beta_bedrock_agent` data source in the Anthropic Terraform provider (public beta) reads a Managed Agents agent on Amazon Bedrock. Several of its read-only attributes hold an ARN, and each one identifies a different thing.

**The agent.** `resource_arn` identifies the agent itself and does not point to an IAM role. Its value never changes. An agent that was created without one returns null.

**A role for sessions.** `execution_identity.aws_role.role_arn` names the IAM role that a session of the agent can take when its create-session request names no role. As an object it has the shape `{"type": "aws_role", "role_arn": "<role ARN>"}`. Two readings of it are wrong. It is not a restriction, since a create-session request can name another role, and it is not the execution role of the session's sandbox. The `execution_identity` attribute is null only for an agent stored with no role, and no request can create such an agent.

**An IAM user who created the agent.** `created_by.iam_user_actor.arn` records the user's ARN at the time of the request. Unlike `resource_arn`, a user's ARN can change: renaming the user alters the ARN, while the unique ID reported in `iam_user_id` stays the same.

**A gateway.** Each entry in `mcp_servers`, the list of MCP servers that the agent connects to, is an `aws_agentcore_gateway` object. Its `gateway_arn` is the ARN of the gateway. The neighboring `name` field is the server's unique name, and mcp_toolset configurations refer to the server by that name.